Users of a houseplant-care app upload photos of yellowing leaves and ask what is wrong. At present the app makes them fill in a form describing color, spots and leaf shape, and passes only those words to Claude. Many give up halfway through the form.

Vision, a Claude Platform feature, lets Claude read and analyze images that the developer sends to it. The app can send the photo itself along with the user's question, so the description form is no longer the only route.

All current Claude models (Claude Fable 5.2, Claude Opus 5.6, Claude Sonnet 5.6 and Claude Haiku 5.5) support text and image input with text output. The app therefore gets a written analysis back. Since vision covers reading as well as analyzing, a snapshot of a fertilizer label is another image worth sending.